**String or array for tool output? I've seen both in Claude API code.**

*Trying to work out which one is the typo.*

Both are valid. The `content` field of a `tool_result` block, where a tool's output goes, accepts either a plain string such as `"15 degrees"` or a list of content blocks. In list form, the permitted types are `text`, `image`, `document` and `search_result`.

```json
{
  "type": "tool_result",
  "tool_use_id": "toolu_01A09q90qw90lq917835lq9",
  "content": [{ "type": "text", "text": "15 degrees" }]
}
```

The choice is narrower when you answer a member tool of the computer use or browser use toolset. Those results may contain only `text` and `image` blocks, and a browser use result may add one `browser_state` block, which is all that the tab-management members return.